Some station descriptions for a bike-share map failed in a bulk Claude run, and the developer's log only says "failed" beside each one. She wants to know whether her requests were malformed or whether something went wrong on the server, but cannot find the field that tells her.

In the Message Batches API on Claude Platform, the API error of an `"errored"` result sits two `error` levels deep. The TypeScript path is `result.result.error.error`:

```typescript
for await (const result of await client.messages.batches.results(messageBatch.id)) {
  if (result.result.type === "errored") {
    const apiError = result.result.error.error;
    if (apiError.type === "invalid_request_error") {
      console.log(`[${result.custom_id}] Validation error - fix and retry`);
    } else {
      console.log(`[${result.custom_id}] Server error - safe to retry`);
    }
  }
}
```

The `type` on that inner object makes the distinction. A value of `"invalid_request_error"` marks a validation error, and the code treats any other value as a server error.